`classifierContext` is an optional string in a `PostToolUse` hook's `hookSpecificOutput` in the TypeScript Agent SDK. It gives the auto mode permission classifier a short note about the result of the tool call. The cap is 2000 characters, and all hooks responding to the same call share that allowance. The field is honored on synchronous hook responses only. Do not copy untrusted tool output into it.

```typescript
const output: SyncHookJSONOutput = {
  hookSpecificOutput: {
    hookEventName: "PostToolUse",
    classifierContext: "...",
  },
};
```